`toolset_name` and `name` together form the dispatch key for computer use and browser use calls in the Claude Messages API. In the `tool_use` block, `toolset_name` is `computer` or `browser` and `name` is the member. The name alone is insufficient: `screenshot` exists in both toolsets, and a custom tool might share a member's name. `input` holds the member's parameters and no `action` field. Only member results echo `toolset_name`. Several member calls in one turn form a batch action, which your application runs in order.